A bakery owner hasn't posted anything in months and worries that an AI tool will hand her a schedule she can't keep up. In the worked example for the social-content-engine skill, from Anthropic's small-business plugin, Claude settles the pace first. It begins by opening the existing content calendar. If there isn't one, it says so and agrees a cadence, meaning how often to post, before drafting anything.

The cadence is sized to what the business can handle. For the sample company, Okonkwo Mechanical, Claude writes:

```
You're a four-tech shop with an office manager, so three posts a week is
realistic and two is comfortable. I'd start at two and add the third once
it's sticking. Sound right?
```

The owner, Ray Okonkwo, picks two a week for 30 days, on Facebook and Instagram.